Managing AI support agents from Claude means looking them up, making new ones, changing them and checking their results. For lookup there are `chatbase_list_agents` and `chatbase_get_agent`; for new agents, `chatbase_create_agent` and `chatbase_clone_agent`. Changes go through `chatbase_update_agent`, `chatbase_update_agent_styles` and `chatbase_update_agent_auto_retrain`, removal through `chatbase_delete_agent`, and results through `chatbase_get_agent_analytics`. All nine belong to the Chatbase MCP server in the Claude marketplace, which keeps delete switched off until the user allows it.